Lucía, a freelance web developer, kicks off several Claude Code jobs for different clients each morning. By mid-morning she has lost track of which job is still working and which one has been sitting idle, waiting for her answer to a question.

Agent view in Claude Code gives her one place to check. It is a screen where she starts background sessions (sessions that keep running without a terminal attached) and sees which of them need her input. She opens it with:

```bash
claude agents
```

From that screen she can start the client jobs as background sessions and then give her attention to the ones that are waiting on her. Agent view is in research preview.